**Our VPC allows all outbound traffic by default. Can I leave it that way for a self-hosted Claude Managed Agents sandbox whose tools call just one internal service?**

Don't. In the self-hosted sandbox beta, your VPC and firewall rules determine what the sandbox can reach on the network. With no egress restrictions, a compromised tool execution can connect to arbitrary external hosts. Since your tools need one service, allow outbound traffic only to the endpoints they require.

Apply the same thinking to the filesystem. Tools run with whatever permissions your process has, so mount only the directories they need. Narrowing both network and filesystem reach limits how much damage a compromised tool execution can do.